**`NPM_TOKEN` in the QuickDesign CLI repository**

`NPM_TOKEN` is the GitHub secret that maintainers of the QuickDesign CLI add during a one-time repository setup for publishing. Its value is a granular access token created on npm with scope `@quickdesign`, read+write permission and bypass-2FA. The secret is added in the repository under Settings → Secrets and variables → Actions, and publishes themselves are automated through GitHub Actions.